**Q: What exactly goes in the API request for the Python support chatbot in Anthropic's Claude customer support guide? Model, token limit, tools?**

The `ChatBot` class's `generate_message` method makes this call, where `self.anthropic` is an `Anthropic()` client from the Python SDK:

```python
response = self.anthropic.messages.create(
    model=MODEL,
    system=IDENTITY,
    max_tokens=max_tokens,
    messages=messages,
    tools=TOOLS,
)
```

`MODEL` is `"claude-opus-5-6"`, and the calling method passes `max_tokens=2048`. `IDENTITY` is the string used as the system prompt, `messages` is the conversation history, and `TOOLS` is the list of client-side tool definitions, which holds one quoting tool named `get_quote`.

The constants live in your own `config.py`, together with the function that implements the tool. Bring them into `chatbot.py` with `from config import IDENTITY, TOOLS, MODEL, get_quote`.